`event.id` is the top-level identifier of a Managed Agents webhook event, and it has the same value as the `webhook-id` header. It identifies the event, not the delivery, so every attempt to deliver one event carries the same ID. Because an endpoint can receive an event more than once, handlers dedupe on this value. In a Flask handler with the Python SDK, where `event` comes from `client.beta.webhooks.unwrap()` and `seen_event_ids` is your own set:

```python
if event.id in seen_event_ids:
    return "", 204
seen_event_ids.add(event.id)
```